**Email to the team: default model for our open-source chat library**

Hi all,

Our library's long-chat mode relies on keep-tail compaction, in which the Claude Messages API summarizes older turns and we resend the newest turns verbatim after the summary. Users deploy us on whichever cloud they have, so I compared model support before proposing a default.

Claude Opus 5.6 looked attractive, but it has gaps. It is supported for this feature on the Claude API, Amazon Bedrock (bedrock-runtime), Claude Platform on AWS, Google Cloud (Google managed) and Microsoft Foundry (hosted on Anthropic). Plain Amazon Bedrock and Microsoft Foundry (hosted on Azure) do not list it. Claude Fable 5.2, Opus 4.6 and Sonnet 4.6 follow the same pattern: present on those five, absent from those two.

The tightest limit comes from Foundry hosted on Azure, whose list is the shortest at seven models: Opus 5.5, Opus 5, Opus 4.8, Sonnet 5.6, Sonnet 5.5, Sonnet 5 and Haiku 5.5. No Fable or Mythos model is among them, and Opus 4.7 is missing as well.

Remove Sonnet 5.6, which plain Amazon Bedrock lacks, and six models remain that work on all seven platforms named above:

- Claude Opus 5.5, Opus 5 and Opus 4.8
- Claude Sonnet 5.5 and Sonnet 5
- Claude Haiku 5.5

I propose that the default come from these six, with the others available by configuration.

Our README should also label the mode as beta. No platform offers keep-tail compaction in any other status, it is limited to select models, and callers opt in through a beta header, the mechanism that unlocks experimental features and new model capabilities before they enter the standard API.